Stage two of the measured search, which weighs latency changes for a Claude API workload on an eval, begins once the plan has been agreed. It has three parts. The baseline, meaning the current setup, is run. Five decision rules are written down. The plan is then priced with the final re-run held back; that re-run is the fresh pass at the end that produces the reported numbers.